A warehouse supervisor asks Claude to look over an Excel inventory sheet holding about 9,000 filled cells. She notices that Claude reads the sheet several times and worries that the first attempts failed.

Repeated reads are expected. One read by Claude for M365 in Excel returns up to 2,000 cells with data, so Claude reads a large sheet in several steps. Her 9,000 filled cells cannot come back from a single read.

If she needs only part of the inventory, she should name the sheet and range in her request so that Claude for M365 gets just what the task needs. While the reads run, she should let each step finish and avoid clicking, typing, or editing in Excel.